A market-research firm has an analyst agent on Claude Opus 4.7 that reads hundreds of survey transcripts per job. The manager has blocked out a sprint for rewriting request code to reach the best model in the same series, and fears a surcharge on very long inputs.

The rewrite isn't needed. Claude Opus 4.8, the most capable model in the Opus 4 series, has the same API surface as Claude Opus 4.7: thinking is adaptive only, and sampling parameters and `budget_tokens` are removed on both. Moving from 4.7 to 4.8 brings no new breaking changes. The work is a model-ID swap to `claude-opus-4-8` plus re-tuning the prompts.

Both models have a 1M context window. On Claude Opus 4.8, that window comes at standard API pricing with no long-context premium, so large transcript sets are billed at the normal rate.